**Q: Which prompt lines trigger which lookups in the Agent SDK workshop's account-intelligence breakout?**

Two elements of the starting `SYSTEM_PROMPT` in `config.py` drive the lookups for account A-2201 in Anthropic's Agent SDK workshop (anthropics/agent-sdk-workshop). "Review interaction history" leads the agent to call the `get_ticket` and `list_open_tickets` tools, and it finds INT-0917, the email reporting that the account's executive sponsor is leaving. "Check the sales playbooks" leads the agent to search the knowledge base, where it finds `kb-churn-signals`, the playbook that ranks sponsor departure as the #1 leading indicator of churn regardless of usage metrics.